A developer-written Python `chat` helper for multi-turn tool use with Claude on Amazon Bedrock can hand back a single dictionary instead of returning text and parts separately:

```python
def chat(messages, tools=None, system=None, **kwargs):
    # ... existing code ...

    return {
        "parts": parts,
        "stop_reason": response["stopReason"],
        "text": "\n".join([p["text"] for p in parts if "text" in p])
    }
```

The `parts` key holds the content parts of Claude's response, `stop_reason` says why Claude stopped generating, and `text` joins every text part with newlines.